`client.Beta.Agents.Archive` in Go, and `client.beta.agents.archive` in Python and TypeScript, put a Managed Agents (beta) agent into a read-only state for good. Sessions that already exist continue, but new sessions cannot reference the archived agent. Nothing reverses the call, because the API has no unarchive operation. Agents also lack a `delete` method, so archiving is the only removal available for them.